Scanning an Agent Skill's scripts before release, an author should look for two defects to remove. One is any value that appears with no reason given for it, which needs a justification. The other is any file path containing a backslash, such as `reference\guide.md`, which should be rewritten with forward slashes as `reference/guide.md`. Claude navigates the Skill's directory like a filesystem, so file paths matter. The checklist for effective Skills calls the first defect a "voodoo constant" and the second a Windows-style path.